Soil-test results arrive as CSV files at an agronomy startup, which uploads them and has Claude run a script to chart nutrient levels. Everything happens through one Messages API call in a zero-retention workspace, so the developer writes "whole request covered" in the design notes.

The note needs correcting. The workspace uses Enterprise Frontier Safeguards (EFS), a beta offering that covers Messages API requests in a workspace configured for it. EFS doesn't cover data that Claude Platform features store for their own use, even within a Messages API request. Examples of such data are code execution containers, Files API uploads, Batch API results, and Claude Managed Agents sessions. For this app, the uploaded CSV files and the container that runs the script both fall outside EFS. The developer looks up the data retention behavior of each feature separately.